**My understanding is that numbers in Anthropic's Usage and Cost Analytics API usually show up within a few hours but can lag by as much as a day. Have I got that right?**

Yes, that matches what Anthropic states. Data in the Usage and Cost Analytics API, the beta API that reports token usage and cost for Claude Console and Claude Enterprise organizations, typically refreshes within 4 hours but can take up to 24 hours. Four hours is the typical case and 24 hours is the upper figure given, so a request you made this morning may not appear in the results right away. These figures come from the October 29, 2026 beta announcement.